**A colleague told me the whole session transcript feature of Claude's Compliance API is still beta. True?**

Only partly, because the status depends on the product that produced the session. Coverage is stable for Cowork sessions (both local ones on users' machines and remote ones in the cloud), Claude Code sessions, and Claude for Microsoft 365 sessions from the Excel, PowerPoint, Word, and Outlook add-ins. Beta applies to Claude Science, the Claude add-ins for Google Docs, Google Sheets, and Google Slides, Claude in Chrome, Claude Tag, and the new projects experience. Note that the Microsoft and Google add-ins differ in status although both use `office_agents` values in `product_surface`. All of these endpoints are for Claude Enterprise organizations only.